# Worked example: the SmartSummaryManager class for Zoom's Windows Meeting SDK

Smart Summary is Zoom AI Companion's AI-generated meeting summary. The partner-built Zoom plugin in Anthropic's knowledge-work-plugins repository shows the complete flow in a class named `SmartSummaryManager`.

**Initialization.** The manager fetches the controller, then the summary helper, and returns false if either is null. It then registers `m_handler`, which implements `IMeetingAICompanionSmartSummaryHelperEvent`.

```cpp
bool Initialize(IMeetingService* meetingService) {
    m_aiCtrl = meetingService->GetMeetingAICompanionController();
    if (!m_aiCtrl) return false;

    m_summaryHelper = m_aiCtrl->GetMeetingAICompanionSmartSummaryHelper();
    if (!m_summaryHelper) return false;

    m_handler.m_manager = this;
    m_summaryHelper->SetEvent(&m_handler);
    return true;
}
```

**Enabling and starting.** In `onSmartSummaryStateSupportedButDisabled` the event class calls `EnableSmartSummary()`, and in `onSmartSummaryStateEnabledButNotStarted` it calls `StartSmartSummary()`. Both calls happen only if the delivered handler is non-null and `IsForRequest()` returns false. A meeting without support triggers `onSmartSummaryStateNotSupported()`, and a failed start triggers `onFailedToStartSmartSummary(bool bTimeout)`.

**Approving.** Three callbacks each get their own method:

- `onSmartSummaryEnableRequestReceived` calls `ContinueApprove()` on an `IMeetingApproveEnableSmartSummaryHandler`.
- `onSmartSummaryStartRequestReceived` calls `Approve()` on an `IMeetingApproveStartSmartSummaryHandler`.
- `onSmartSummaryEnableActionCallback` calls `Confirm()` on an `IMeetingEnableSmartSummaryActionHandler`.

**Stopping.** Once the summary is running, `onSmartSummaryStateStarted` delivers an `IMeetingStopSmartSummaryHandler*`. The manager keeps it in `m_stopHandler` for later, uses it only if it is non-null, and clears the pointer afterward.

```cpp
void StopSummary() {
    if (m_stopHandler) {
        m_stopHandler->StopSmartSummary();
        m_stopHandler = nullptr;
    }
}
```